**One team's work, two project IDs**

A table that maps each cost code to exactly one claude.ai project ID can fall out of date in a Claude Enterprise organization. Work that began in a classic project may continue in another project with a different ID, and an integration built on project tags (beta in the Admin API) has to account for it. This happens when the classic project is upgraded to the new projects experience, which moves new work to the upgraded project.